Dated April 29, 2025, `text_editor_20250429` brought the text editor tool to Claude 4. The text editor tool is the Anthropic-defined tool that Claude uses to view, create and edit text files. Two things changed in this version. The tool's name was updated to reflect its `str_replace`-based architecture, and the `undo_edit` command was removed. Every other capability of the earlier versions was maintained, which left `view`, `create`, `str_replace` and `insert` in place.